**Decision guide: which tag a citation gets in a product-legal launch review**

In Anthropic's claude-for-legal repository, the launch-review skill of the product-legal plugin tells Claude to tag every citation with its source. The questions below lead to the right tag.

**Did a research tool retrieve it?** It keeps that tool's tag: `[Westlaw]`, `[CourtListener]`, `[regulator site]` or the MCP tool name.

**Did it come from a web search?** The tag remains `[web search — verify]`.

**Did the user supply it in the PRD (product requirements document) or seed materials?** The tag remains `[user provided]`.

**Is it a platform rule cited without fetching the live page?** Use `[platform policy — verify against live docs]`. This covers Apple App Store Review Guidelines, Google Play policies, Meta / Snap / TikTok creator rules, ESRB / PEGI descriptors, card-network rules and app-store in-app-purchase policies. `[settled]` is never allowed here, because the skill holds that such policies change without notice and the model's snapshot is almost always stale. A launch that hinges on a platform rule calls for fetching the current policy page in-session.

**Does it come from model knowledge?** Choose one of three tiers:

- `[settled]` suits stable, well-known statutory and regulatory references that are unlikely to have changed, such as FTC Act § 5, GDPR Art. 33 and CCPA § 1798.100. They still need verifying before they clear a launch, at lower priority.
- `[verify]` suits real citations that should be checked: specific implementing regulations, agency guidance, enforcement actions, case holdings, thresholds, effective dates and post-2023 amendments.
- `[verify-pinpoint]` suits subsection letters, volume/page numbers and paragraph numbers. The skill assigns these the highest fabrication risk and requires a check against a primary source every time.

Three tiers replace a single "verify" tag so that the real verification work is visible, and the tags are never stripped or collapsed.